**Q: Contextual Embeddings: what are they?**

Contextual Embeddings are a Contextual Retrieval technique for Retrieval Augmented Generation (RAG), the approach in which Claude answers from documents retrieved out of your own corpus. The technique is presented in the Claude Cookbook guide "Enhancing RAG with contextual retrieval", published September 13, 2024.

A RAG pipeline normally splits documents into chunks and embeds each chunk, meaning it converts the text into a vector for similarity search. With Contextual Embeddings, relevant context is added to every chunk first, and the embedding is computed afterwards. Each embedded chunk is of higher quality as a result, retrieval becomes more accurate, and the overall system performs better. The method targets chunks that lack sufficient context when they stand alone.